Repeated upload overhead, drift at chunk boundaries, variability in browser codecs and containers, and the complexity of stitching transcripts together all come with cutting microphone audio into short pieces and transcribing each as a separate file. The Zoom plugin for Claude lists these four costs in its `scribe` skill as a warning about browser microphone pseudo-streaming through Zoom AI Services Scribe.